**My cleanup script deletes Claude Code managed settings for every RBAC group. Groups that never had settings just return success, don't they?**

They return an error. When the RBAC Group has no Claude Code managed settings, `DELETE /v1/organizations/claude_code/managed_settings/rbac_groups/{rbac_group_id}` responds with HTTP `404` and the error code `rbac_group_managed_settings_not_found`, found at `error.details.error_code` in the response body. Have the script read that code instead of relying on the status alone, because a missing `anthropic-beta: ce-claude-code-managed-settings-2026-10-06` header or an organization not enabled for the beta also yields `404`. The Claude Code Managed Settings API is in beta and serves Claude Enterprise organizations only.